`Anthropic\Lib\Middleware\BetaFallbackState` holds state for `RefusalFallbackMiddleware`, the Anthropic PHP SDK's client-side way of retrying refused `->beta->messages` calls on providers that lack server-side fallbacks. Its lifetime matches a conversation: code creates one when the conversation begins and supplies it under `fallbackState` in `requestOptions`.

```php
$state = new BetaFallbackState();

$message = $client->beta->messages->create(
    model: $modelId,
    maxTokens: 16000,
    messages: $messages,
    requestOptions: ['fallbackState' => $state],
);
```

Here `$client` was already given the middleware. The approach doesn't apply to `MantleClient` or `Foundry\Client`, where developers write the retry themselves.